# Requirements, Dependencies and Notices Compared in claude-code-playground Entries

Three sections of the entry README template in anthropics/claude-code-playground, the Anthropic DevRel team's repository of Claude Code setups, skills and demos, deal with things that an entry needs or names. Each has a different scope and format.

| Section | What it records | Format |
| --- | --- | --- |
| Run it | Accounts, environment variables and other needs, then how to run the entry | Requirements, then numbered steps |
| Dependencies | Runtime and build dependencies | A table, one row per dependency |
| Third-party notices | Third-party products, services or marks named in the entry | One line for each |

The first two divide the work between them. "Run it" lists whatever is needed that does not already appear in the Dependencies table, and it calls for a `.env.example` file if the entry has any environment variables. The Dependencies table has four columns:

```markdown
| Name | Version | License (SPDX) | Source |
| --- | --- | --- | --- |
| ... | ... | ... | ... |
```

Licenses are written as SPDX identifiers, which are short license names such as MIT, Apache-2.0, BSD-3-Clause or ISC. A license that is not permissive has to be flagged in the pull request.

"Third-party notices" is triggered by naming a product, service or mark, and each line follows this wording:

```markdown
[Product] is a trademark of [Owner]; use here is descriptive and implies no endorsement.
```

Dependencies and Third-party notices share a rule for the empty case: the author writes "None" when there is nothing to list.